Priya runs a small design team that works side by side every day, yet she still can't explain why two of her best people keep talking past each other. She wants to understand how her colleagues work together, and the tips she finds online seem written for nobody in particular.

The Cloverleaf plugin, listed in the Claude marketplace, is built for this kind of question. It brings Cloverleaf's personality insights into Claude so that a user can understand how they and their colleagues work together. Cloverleaf describes the coaching as "grounded in real assessment data, not generic advice." To use it, Priya adds the plugin to Claude from its marketplace listing and connects her Cloverleaf account, which must have completed assessments. She can then ask Claude about the two designers.